**Messaging Claude from a phone to get work done on a computer**

Typing a request on a phone and having Claude act on it on the user's computer was the purpose of a limited beta feature for Claude Cowork. That feature was named Dispatch, and it is now retired. A person looking for this phone-to-computer workflow under the Dispatch name can find out where to work next in the support article at https://support.claude.com/en/articles/13947068.